**Q: Our team lead added a deny rule, `Bash(git push *)`, to Claude Code. If I push and open the PR by hand, will `/ship` still follow up on it?**

Not while that rule is in place. A deny rule such as `Bash(git push *)` can forbid the commit, the push, or the opening of the pull request by `/ship`. You can take those steps yourself, provided that whoever set the rule agrees.

The follow-up is a separate matter. A watch, meaning Claude's ongoing work on the pull request from your session, needs `git commit` and `git push` as well. If the rule forbids either one, as yours does for pushing, have it removed before you run `/ship` again.